# The `ic-memo` Command in Claude for Financial Services

Anthropic's GitHub repository anthropics/financial-services, titled "Claude for Financial Services," holds reference agents, skills, and data connectors for investment banking, equity research, private equity, and wealth management. Its vertical plugins bundle skills, slash commands, and data connectors by line of business. The private-equity plugin includes a slash command named `ic-memo`, which drafts an investment committee (IC) memo.

The command is defined in `plugins/vertical-plugins/private-equity/commands/ic-memo.md`, and the whole file reads:

```markdown
---
description: Draft an investment committee memo
argument-hint: "[company name]"
---

Load the `ic-memo` skill and draft a structured IC memo synthesizing due diligence findings, financial analysis, and deal terms.

If a company name is provided, use it. Otherwise ask the user for the target and available materials.
```

Two fields sit in the header. The `description` gives the command's purpose, and the `argument-hint` shows that the expected argument is a company name.

The body carries two instructions. The first directs Claude to load a skill that is also called `ic-memo` and to write a structured memo that brings together three kinds of input: due diligence findings, financial analysis, and deal terms. The second handles the argument. A supplied company name is used, and when none is given Claude is told to ask the user for the target and for the materials that are available.

The repository's README limits what such a draft is. It states that nothing in the repository constitutes investment, legal, tax, or accounting advice, and it describes memos and similar outputs as analyst work product for review by a qualified professional. An IC memo drafted through this command is therefore staged for human sign-off.